Counting seemed simple enough: a food-truck menu planner remembered that it had handled 40 updates from its agent and skipped that many after reconnecting. The Claude Managed Agents pattern for PHP (beta namespace) tracks identity instead of position. A single array, `$seenEventIds`, is keyed by `$event->id`. With the stream already open through a streaming Guzzle transporter, the array is filled from the session's history. The live loop then skips every ID that is set, and records each new ID before handling the event.

```php
// $stream is already open via streamStream()
$seenEventIds = [];
foreach ($client->beta->sessions->events->list($session->id)->pagingEachItem() as $event) {
    $seenEventIds[$event->id] = true;
}

foreach ($stream as $event) {
    if (isset($seenEventIds[$event->id])) {
        continue;
    }
    $seenEventIds[$event->id] = true;
    // handle the new event here
}
$stream->close();
```

While reading the history, also answer any `ask` call that has no confirmation and no result.